Telefan and The Collective are two apps that Anthropic's case study cites as built by users of Anything, the Claude-powered app-building platform. Telefan, launched by French film director Laurent, is a streaming app with voice-driven discovery that helps people discover thousands of hard-to-find French TV films. The Collective is a social app for making friends and meeting people in the Philadelphia area, built by a user with no engineering background. A further user was creating an AI radio station where listeners generate music through the ElevenLabs API and earn royalties when their tracks are played.